**I already have an Admin API key for our organization. Can I use it to manage service accounts through the Claude API?**

No. The Claude API's Service Accounts endpoints, which all sit under `/v1/organizations/service_accounts`, do not accept Admin API keys. Every one of them requires an OAuth access token that carries the `org:admin` scope.

The rule has no exception for read-only calls. It covers creating, listing, getting, updating and archiving a service account, and it also covers the three workspace endpoints: adding a workspace to a service account, listing a service account's workspaces and removing a workspace from one. An `org:admin` token comes from `ant auth login --scope org:admin` or from a workload identity federation rule.